**Is the `budget` on a Claude Managed Agents session just an advisory number, or does it really limit spending?**

It is a hard spend cap. You set it in the body of `POST /v1/sessions` (beta `managed-agents-2026-04-01`):

```bash
curl -X POST https://api.anthropic.com/v1/sessions \
  -H "Content-Type: application/json" \
  -H "x-api-key: $ANTHROPIC_API_KEY" \
  -H "anthropic-version: 2026-10-21" \
  -H "anthropic-beta: managed-agents-2026-04-01" \
  -d '{
    "agent": { "type": "agent", "id": "agent_abc123" },
    "environment_id": "env_abc123",
    "async_tools": { "type": "enabled" },
    "budget": {
      "type": "limit",
      "max_list_cost": { "amount": "2500", "currency": "USD" }
    }
  }'
```

Three conditions apply. Spending is measured at list prices, as the name `max_list_cost` suggests. USD is the only supported currency. And the budget is create-only, so a session can gain one only at the moment it is created. The `amount` is in cents, which makes `"2500"` a $25.00 cap.